**Code review: login keys in a Claude apps gateway policy**

The change under review tries to send developers to a Claude apps gateway by adding a login key to the managed policies in `gateway.yaml`:

```yaml
managed:
  policies:
    - match: {}
      cli:
        availableModels: [claude-opus-4-8, claude-sonnet-4-6, claude-haiku-4-5]
        forceLoginMethod: gateway
```

**Blocking: remove `forceLoginMethod` from the policy.** Both `forceLoginMethod` and `forceLoginOrgUUID` must stay out of the settings that gateway policies deliver. With either one included, Claude Code can exit at startup on machines that have an API key, an auth token, or an `apiKeyHelper`. Signing in does not protect developers from that exit.

**The key is also on the wrong side of the connection.** Login keys tell the client where the gateway is, so the gateway can't be the thing that pushes them. They go in Claude Code's managed settings on each developer machine:

```json
{
  "forceLoginMethod": "gateway",
  "forceLoginGatewayUrl": "https://claude-gateway.internal.example.com",
  "parentSettingsBehavior": "merge",
  "allowedProviders": ["gateway"]
}
```

**Two notes on this suggested `managed-settings.json`.** The `"parentSettingsBehavior": "merge"` line is there for Claude Desktop, which passes the egress allowlist to its embedded Claude Code sessions; `"merge"` keeps that working. The `allowedProviders` line is optional and refuses Claude Code sessions that aren't on the gateway named in `forceLoginGatewayUrl`. It requires Claude Code v2.1.285 or later and applies to Claude Desktop's Cowork and Code tab sessions too. Exclude that key from the gateway host, where `claude gateway` refuses to run with it.